One eval report builder can be counted on to be present wherever the Claude API skill has been extracted. It draws no charts and embeds no transcripts, so reading what the Claude app did means following the link to a trace file. What it does deliver is a single static `report.html` containing the per-variant summary and a sortable table of cases with primary metric per variant, split, tags and prompt. This builder is `build-report-lite.mjs`.